A data analyst scripting with the `anthropic` gem reads a field from a response object and gets an exception where she expected a value. In the Anthropic Ruby SDK this is `ConversionError`, raised by a typed reader whose value didn't fit the model class. The message points at `Model[:field]` as the way to get the raw value, and `cause` carries the underlying error, so she can inspect both.

A problem with her setup would look different. `ConfigurationError` covers the credentials/config layer. Where a family of failures deserves its own type, the SDK keeps feature-specific subclasses next to their feature: `Credentials::WorkloadIdentityError`, `APIResponse::ConsumedBodyError` and the session accumulator's `AccumulationError`. All of them belong to the `Anthropic::Errors::Error` family.